An administrator hands Sofia a JSON key file for a service account and tells her that the nightly reporting job must use it when calling Claude through Google Vertex AI. She needs a way to point her JavaScript client at that file.

The `googleAuth` option of `AnthropicVertex`, the client in the Anthropic SDK for Google Vertex (`@anthropic-ai/vertex-sdk`), exists for customizing authentication. It takes a `GoogleAuth` instance imported from `google-auth-library`:

```js
import { AnthropicVertex } from '@anthropic-ai/vertex-sdk';
import { GoogleAuth } from 'google-auth-library';

const client = new AnthropicVertex({
  googleAuth: new GoogleAuth({
    scopes: 'https://www.googleapis.com/auth/cloud-platform',
    keyFile: '/path/to/service-account.json',
  }),
  region: 'global',
  projectId: 'my-project-id',
});
```

Sofia puts the location of her key file in `keyFile` and her project ID in `projectId`. The `scopes` and `keyFile` settings belong inside `GoogleAuth`, while `region` and `projectId` sit beside it in the client's constructor.